# Post-incident review: an EFS workspace switched buckets in the wrong order

**Context.** A team uses Enterprise Frontier Safeguards (EFS, in beta) with customer-owned storage, which keeps a workspace's Sealed Safety Data in the team's own Amazon S3 bucket. They moved one workspace to a replacement bucket through the Claude Admin API.

**What happened**

1. The new bucket was registered and then activated with a request that has no body. Anthropic's checks of the bucket, its KMS key and the roles for Sealed Safety Data passed, and the status became `available`.
2. The operator detached the old bucket "to start clean".
3. The attach request for the new bucket succeeded, and its status became `active`.
4. The operator took `active` as the finish line and closed the ticket.

**Finding 1: the detach came too early.** When the old bucket is detached first, new Sealed Safety Data can go to Anthropic-managed storage. The attach request with the new bucket's ID belongs at a point when the old bucket is still attached. Where `transcripts_storage` names the old bucket, that same request has to set it to the new ID.

**Finding 2: the wrong evidence was used.** `active` reports that the request succeeded, and reading the workspace back proves no more than that. An attach has taken effect when new objects arrive under `slab/` or `safeguards-data/slab/`. That evidence fails if another workspace already sends data to the bucket, and then the Anthropic account team should be asked before real traffic is sent.

**Finding 3: no waiting period was observed.** An attach isn't immediate, and in the meantime data from a workspace that had no safety data bucket might land in Anthropic-managed storage. Anthropic's servers don't all pick up the change together, so only test requests with no sensitive data should be sent until 10 minutes after the first new object arrives.